**Can a single session of a Claude managed agent run in a different geography from the agent's usual one?**

Yes. Claude Managed Agents handles data residency at two levels. The agent's model configuration can pin `inference_geo`, which fixes the geography that serves model requests for sessions running that agent. A session can then override the pin, and that override is supplied at session creation.

For example, an agent pinned to `"global"` can have one session created with `"us"`. Those two values are the only inference geos available. This differs from the Messages API, where `inference_geo` goes on each request or comes from a workspace default. Data residency for Managed Agents is available on the Claude API and Claude Platform on AWS.